Not every tool can be introduced by writing its definition into a message on the Claude API. For two tools, the route during the `inline-tools-2026-09-15` beta is to list them in `tools` and then add them by reference when they are wanted. Because that array is meant to stay exactly as the first request sent it, the declaration has to be planned at the start of the conversation. The two are the browser use tool and the computer use tool.